A project in Claude keeps instructions and files together so they don't have to be supplied again. Standards and version rules are written once into project instructions, and a unit's source pages stay in the project's files. Every page in the unit is then one short prompt away from the full set of materials, as in this Claude Cowork example: "Build the deck, three reading handouts, and exit ticket for tectonics-textbook-p218-219.jpg. Use the standards and version rules in project instructions." Without a project, each new conversation requires uploading the files and restating the rules.